Route drivers for a vending-machine operator leave the depot at six, and their refill lists must be ready before then. At present a timer on an old office PC starts the planning agent, and a second script asks every minute whether the work has finished.

Both pieces have counterparts in Claude Managed Agents. A scheduled deployment runs an agent on a cron schedule, so the agent starts sessions by itself. With a nightly schedule in place, the office PC no longer has to launch anything.

Webhooks replace the polling script. They are notifications sent to your HTTPS endpoint when events happen in your Managed Agents resources, such as a change in a session's status. The operator's endpoint receives the status notification for the nightly session and can trigger the step that sends lists to the drivers.